**Q: Why did /math-proof:siege run ledger.py with no arguments before doing anything, then tell me to reinstall?**

That first call is a check. Before its Setup step, the siege skill of the math-proof plugin for Claude Code runs its bookkeeping script, ledger.py, once with no arguments and expects a line beginning "usage:". If Python runs but cannot open the script, the path is wrong, so it is resolved again by the fallbacks (`${CLAUDE_PLUGIN_ROOT}/skills/siege/scripts/ledger.py`, then a Glob for `**/skills/siege/scripts/ledger.py` under ~/.claude) and the script is run once more. If no ledger.py can be found, the skill tells Claude to say that the plugin's files are not where expected, advise reinstalling math-proof from `/plugin`, and stop.